# Requirements: a native eval runner for a Python-only service

**Context.** The service calls Claude, and its machines have neither `node` nor `bun`. The Claude API skill ships a JavaScript runner scaffold, but its `/claude-api build-eval` workflow does not ask anyone to install a JavaScript runtime. The runner is written in Python against the same contract.

**R1. Directories.** Output goes into variant directories, one per version of the app under test, named exactly `baseline` or `v<N>`.

**R2. Files.** The runner writes `results.jsonl` rows, one transcript per case and repetition at `traces/<id>_rep<k>.json`, and `errors.jsonl`. Fields follow the reference in `shared/evals/report/SCHEMA.md`.

**R3. Flags.** The command line accepts `--variant`, `--model` and `--reps`.

**R4. Resilience.** Filenames are rep-aware and a run can resume. The runner has backoff, a wall-clock ceiling per case and a failure sidecar.

**R5. Harness-integrity gate.** The runner computes a sha over its own file plus the files named in `_state.json.harness_paths`. On a mismatch it refuses to run until the harness is re-approved.

**R6. Approval authority.** Re-approval comes from the user. An AI agent working in the repository never grants it, which is the same rule that governs the scaffold's `--approve-harness` flag.

**Out of scope: an HTML index.** The runner does not generate one. Reports come from the skill's two builders in `shared/evals/report/`, `build-report.mjs` and `build-report-lite.mjs`. Both read the flow directory `.claude/hillclimb/<flow>/`, and both write `trajectory/scores.tsv`. They need `node` or `bun`, so without either runtime the deliverable is a markdown table computed from `results.jsonl`, plus the trace file paths.